**Q: In the listener-creator template, I'm assuming I can leave `description` out of the config. Right? And what are the other fields for?**

Right, the template calls `description` optional but helpful. In the listener-creator skill of Anthropic's Email Agent Demo, each listener file exports a `config` object typed `ListenerConfig` with five fields:

```typescript
export const config: ListenerConfig = {
  id: "unique_listener_id",
  name: "Human Readable Name",
  description: "What this does",
  enabled: true,
  event: "email_received"
};
```

The `id` should be unique and descriptive. The `name` is a human-readable label for display in the UI. Setting `enabled` to `true` makes the listener start enabled, which matters because the system loads enabled listeners automatically. The `event` field holds the event type that triggers the listener.